**Unwrapping `TextCitation` in the Anthropic C# SDK**

*I'm iterating `TextBlock.Citations` on a Claude response. How do I get from each entry to a concrete type with location fields?*

Every entry is a `TextCitation`, a union that wraps one of several location types. You can switch on its `.Value`:

```csharp
foreach (var citation in text.Citations ?? [])
{
    switch (citation.Value)
    {
        case CitationCharLocation c:
            Console.WriteLine($"{c.CitedText} (chars {c.StartCharIndex}-{c.EndCharIndex})");
            break;
        case CitationPageLocation p:
            Console.WriteLine($"{p.CitedText} (pages {p.StartPageNumber}-{p.EndPageNumber})");
            break;
    }
}
```

Here `text` is a `TextBlock` from the response. Alternatively, call one of the five accessor methods on the `TextCitation`:

- `TryPickCitationCharLocation`
- `TryPickCitationPageLocation`
- `TryPickCitationContentBlockLocation`
- `TryPickCitationsSearchResultLocation`
- `TryPickCitationsWebSearchResultLocation`

Both approaches are available in the C# SDK, so choose the one that suits your code.